**Q: I advise undergrads, and I'm skeptical of the usual polls where students self-report their AI habits. Isn't Anthropic's student report just another survey?**

It isn't a survey. "Anthropic Education Report: How university students use Claude" draws on real conversations rather than survey answers, and it describes how university students bring Claude into their academic work.

The report is one of four Anthropic Education Reports in Claude Academy's "Collaborating with AI" collection. If the faculty side interests you as well, the collection also holds "Anthropic Education Report: How educators use Claude", which is research on 74,000 educator conversations. The remaining two reports are "The AI Fluency Index" and "How people check Claude's work".